**Say my agent needs to call a function I wrote, like one that fetches a shipping quote. How does Claude Managed Agents tell me to run it?**

Through an event. In Claude Managed Agents (beta), your function is a custom tool, which you declare with JSON Schema. When the agent wants it, an `agent.custom_tool_use` event shows up on the session's event stream, and your client executes the function at that point.

This differs from a Messages API loop, where you iterate the `tool_use` content blocks of each response, run every tool, and loop back with `tool_result` messages. Custom tools are the only ones left for your client to execute. Built-in tools run automatically inside the session sandbox.